**`OTEL_LOG_TOOL_CONTENT` in Claude Code**

`OTEL_LOG_TOOL_CONTENT=1` tells Claude Code to log tool content in the `tool.output` span event of its OpenTelemetry traces. The variable is disabled by default and requires tracing. Logged content is truncated at the content limit, which is 60 KB by default. Its scope is that one span event: tool content carried in span attributes is controlled by separate gates of its own.

```bash
export OTEL_LOG_TOOL_CONTENT=1
```